The `--worktree` option of the `claude` command gives a parallel Claude Code task its own worktree. A worktree is a separate Git checkout on its own branch, and it stops sessions from colliding on files. For example, an engineer runs this in one terminal:

```
claude --worktree feature-auth
```

and this in another:

```
claude --worktree fix-rate-limit
```

Every parallel task gets a worktree of its own.